The model ID `claude-opus-5-6` does not appear in the session call of the minimal PHP flow for Claude Managed Agents, and neither do the system prompt or the tools. A session in that flow refers to an existing agent and an environment. The configuration is given a single time, when the reusable, versioned agent is made, and the returned agent ID is stored for later sessions. The method that receives it in SDK 1.0.0 or later is `$client->beta->agents->create()`, with `$tools` holding the toolset entry.

```php
$agent = $client->beta->agents->create(
    name: 'Coding Assistant',
    model: 'claude-opus-5-6',
    system: 'You are a helpful coding assistant.',
    tools: $tools,
);
```